**Q: Moving to a Linux box. Last I heard, the Claude Code command that pulls MCP setups from Claude Desktop doesn't run there. Still true?**

That information is out of date. The command is `claude mcp add-from-claude-desktop`, and Claude Code 2.1.359, released January 5, 2027, added both Windows and Linux support to it. Check your installed version first, then run the command:

```bash
claude --version
claude mcp add-from-claude-desktop
```

If the first line reports 2.1.359 or later, the second is supported on your Linux machine, and on a Windows machine as well. A version before 2.1.359 predates this addition, so update Claude Code before you try the command there.